On one engineer's laptop, Claude Code in VS Code sits waiting on a long log export, and `/tasks` lists nothing. The team's platform administrator, Aisha, opens the engineer's `settings.json` and finds a leftover entry:

```json
{
  "env": {
    "CLAUDE_CODE_DISABLE_MCP_TASK_BACKGROUND": "1"
  }
}
```

The export should run as an MCP task, a job that a Model Context Protocol (MCP) server runs itself while Claude keeps working. In VS Code or a local desktop app session, a missing task row or a failing tool can come from either of two variables: `CLAUDE_CODE_DISABLE_MCP_TASK_BACKGROUND` set to `1`, or `CLAUDE_CODE_MCP_AUTO_BACKGROUND_MS` set to `0`.

Aisha removes the variable and has the engineer start a new session. If no row appears afterward, other causes include Claude Code earlier than v2.1.331 and the first session after an update. A terminal session is the fallback.